Getting real search data without working through a dashboard or exporting anything is the purpose that one Claude marketplace listing claims for its plugin. Questions are put to Claude in ordinary language, and the answers draw on the dataset behind ubersuggest.com. The plugin described this way is Ubersuggest, whose listing presents it as a means of doing SEO (search engine optimization) research within Claude itself.